**Getting existing users ready to import**

Each user moving to Claude Desktop on 3P (Claude Desktop on a third-party provider) copies their own Claude Enterprise history, and admins clear the way first. Identity changes are held back: the SCIM directory and SSO connection for claude.ai stay as they are until the final import, unless the switch is timed for a gap between waves. Network access to the hosts used by sign-in import gets verified. Rollout by group, an organization allowlist, and an import prompt are optional choices. The two things that must be switched on are the import wizard and member data export.